**Taking turns in Claude's live translation**

*Do we have to press a button every time the speaker changes? I expect it works like a walkie-talkie.*

No, there is no button between turns. Once you tap "Start" in live translation, each person sees a short notice, written in their own language, saying that Claude is an AI translating the conversation. From then on, you simply take turns speaking, and neither of you needs to tap anything when the other person starts talking. Claude shows each translation on the shared phone and says it aloud.

This applies to the live translation beta on Pro, Max, and Ultra plans, in Claude for iOS (iPhone only) and Claude for Android.